**Route A comes before Route B in Binder Gauntlet**

Route A of Binder Gauntlet runs the binder design loop on a single GPU, and the plugin's cluster README in anthropics/life-sciences advises doing it once before attempting Route B, where GPU steps become cluster batch jobs. The purpose concerns `TOOLS.md`, the file in which the user tells Claude how to call each design tool. One Route A run proves that file, so it is already known to work by the time the cluster adds unknowns of its own.